**Telling a Managed Agents session what to do, then following up**

With a Claude Managed Agents session created, the instructions for the job are passed in as an event. Follow-up requests, such as asking the agent to check its work once the first turn has finished, use the identical mechanism and the same session ID. In both cases the Python call is `client.beta.sessions.events.send`, and the event it carries has the type `user.message` with the wording inside a text content block. This example is a follow-up to an existing `session`.

```python
client.beta.sessions.events.send(
    session_id=session.id,
    events=[{
        "type": "user.message",
        "content": [{"type": "text", "text": "Re-run every assertion one more time."}],
    }],
)
```